**Unattributed rows in Claude Enterprise cost and usage reports**

Grouping a report divides usage or cost into rows by a dimension such as model or product. In the Claude Enterprise Analytics API, some usage has no value for the chosen dimension, and the report shows it in rows where that field is `null`. The two common cases have different causes.

A missing model reflects usage or cost that isn't attributed to any model. Code execution and some flat fees are examples. In a report grouped by `model`, such rows carry `model: null`, and `context_window` can be `null` as well. Before November 1, 2026 (UTC), some of them carry the string `"no-model"` in that field instead. The two values mean the same thing and belong in one category.

A missing product can be temporary. In a report grouped by `product`, rows that aren't attributed to a known product carry `product: null`, and part of the usage and cost from the latest hours can sit there. This recent activity has no user yet either, which is why `user_usage_report` and `user_cost_report` omit it. A subsequent data refresh fills in the product, along with the user when one exists.

That reassignment determines how a client should store results. Suppose a first request for a recent day returns `"1500.000000"` under `product: null`. Amounts are decimal strings in cents, so this is $15.00 USD. A second request might return the same $15.00 under `chat`. Merging the two responses would record $30.00, so the newer response should replace the rows stored for that day.

To convert any amount to dollars, parse the string as a decimal and divide by 100. Binary floating-point parsing should be avoided for values that might exceed several million dollars.